**The setting that gives Claude Code access to covered models on the Anthropic API**

A team with zero data retention (ZDR) that runs Claude Code on the Anthropic API and wants covered models (Mythos-class and similarly capable designated models, which require 30-day retention) should check the workspace in use. The workspace's retention setting determines access, since Claude Code follows the data handling of whichever workspace it runs in. Where developers sign in directly, the workspace that needs retention turned on is the organization's Claude Code workspace.